# Checklist before opening a pull request on anthropic-sdk-python

This checklist applies rules from the CLAUDE.md of the Anthropic Python SDK repository to the last steps of a contribution.

1. **Look over the comments in the diff.** A provenance comment is one that marks code as hand-written or mentions Stainless, the name in the trailer on the code generator's commits. CLAUDE.md says not to add such a comment, and to delete one found in a block that is already being edited.

2. **Format the code.** The format script runs `ruff format` and `ruff check --fix`. It also formats the code blocks in `README.md` and `api.md`.

   ```sh
   ./scripts/format
   ```

3. **Lint the code.** The lint script makes five checks: ruff, a dependency-cap check, pyright in strict mode, mypy, and a smoke test that runs `import anthropic`.

   ```sh
   ./scripts/lint
   ```

4. **Run the tests.** The test script runs the suite. It starts a Steady mock server on port 4010, and setting `TEST_API_BASE_URL` stops it from doing so.

   ```sh
   ./scripts/test
   ```

5. **Confirm that the target is not `next`.** In the public repository, `next` is a release branch that only automation writes to. Release-please runs on it and merges `next` into `main` when a release happens. Contributors do not open PRs against `next`, and they do not merge or push to it by hand. An ordinary PR in the public repository goes to `main`, the default branch.